**From clicking buttons to working well with AI**

Knowing how to operate an AI tool like Claude is only part of working well with it. The rest is judgment that carries over from one kind of situation to another, so that the collaboration is effective. Someone who wants to build that ability can take a free course from Anthropic that treats four competencies in depth through practical exercises and real-world applications. Both the ability and the course go by the name AI Fluency.